All Claude traffic at an online furniture retailer passes through an in-house proxy that reads each message's role and content for cost dashboards. App teams report that their upgraded Anthropic SDKs now have several message types, and the proxy's owner wonders whether the parser needs rewriting.

The split doesn't call for that. In earlier SDK versions, `MessageParam` was one type for all roles. The versions for API version `2026-10-21`, such as Python `anthropic` 2.0.0 and TypeScript `@anthropic-ai/sdk` 1.0.0, give each role its own type: `UserMessageParam`, `AssistantMessageParam` and `SystemMessageParam`. On the beta side, `BetaMessageParam` divides into `BetaUserMessageParam`, `BetaAssistantMessageParam` and `BetaSystemMessageParam`. Despite the new types, the SDK sends requests with the same fields and values as before:

```json
{"role": "user", "content": "Hello, Claude"}
```

The app teams adjust code that builds or types messages; the proxy's message parsing stays as it is.